Getting three protocol files into one, in order, needs only a shell concatenation. The foundation, intervention and operations files are written into `waypoints/protocol_complete.md` like this:

```bash
cat waypoints/02_protocol_foundation.md waypoints/03_protocol_intervention.md waypoints/04_protocol_operations.md > waypoints/protocol_complete.md
```

Follow-up checks confirm that the output file exists and use its size and line count to show that nothing was left out. This is the assembly procedure in Step 5 of the clinical-trial-protocol skill, found in the healthcare plugin of Anthropic's GitHub repository anthropics/healthcare.